# Access errors on the Safety Cases API

Most credential failures on the Claude Compliance API follow a simple pattern, in which a 401 concerns a key that does not authenticate and a 403 concerns a valid key without an accepted scope. The Safety Cases API adds rules of its own, and the fix depends on what was requested.

## Requesting Safety Cases

Use a Console Admin API key (`sk-ant-admin01-...`) that was created while the Safety Cases API is available to your organization. A key created before then gets a 403. If an older Admin API key is refused, create a new one now that the API is available and send that instead.

## Reading a flagged message

Two points set this request apart.

First, it can go without an API key. A flagged message read that sends an access token needs no key. When such a read returns a 401, the token is invalid, expired or revoked, so the token is the credential to examine.

Second, its 403 is not limited to the missing-scope case. The error can have other causes and can arrive with other messages, so read the response before concluding that the key needs a different scope.

## A related exception elsewhere

One more Compliance API 403 is unrelated to scope. On a project in the new projects experience, a project delete or a file delete can be refused by organization settings. That refusal usually includes an error code. When a response carries one, it appears in `error.details.error_code`, and matching on it is safer than matching on message text, which might be reworded.